For six months, a game studio has run build-triage agents on self-hosted Claude Managed Agents. A developer now plans to start automated reviews of their sessions and worries that the first run will bill him for the whole half year of history.

The feature is risk detection, which runs checks that review agent sessions in self-hosted Managed Agents. Its first check reviews sessions from the last 28 days. The studio's first check therefore looks back four weeks, and the six-month archive is the wrong basis for an estimate.

To size that first bill, he should consider the sessions from those 28 days. Each review calls Claude Haiku 5.5 through the server's inference provider, which bills for the calls. Later checks run daily and review new and changed sessions since the last check, so the first check's cost covers a longer window than a daily one.